Under Enterprise Frontier Safeguards (EFS, in beta), your own team, not Anthropic's, reviews whatever the automated misuse-detection systems flag. The review that EFS always keeps off works like this when it is on: a small group of specialists at Anthropic can examine what automated safety monitoring turns up. That arrangement is named Anthropic Human Review, sometimes shortened to Human Review, and it can be on for workspaces that use Anthropic-managed storage.